Several services at a real-estate listings company are pinned to different Opus versions, some older than others. An engineer wants all of them to return property descriptions as data in a fixed shape, and wonders whether the older services must be upgraded first.

The feature he needs is structured outputs on Claude Platform, which makes Claude's response follow a JSON schema sent with the request. It is stable, and these Opus models support it:

- `claude-opus-5-6`
- `claude-opus-5-5`
- `claude-opus-5`
- `claude-opus-4-8`
- `claude-opus-4-7`
- `claude-opus-4-6`
- `claude-opus-4-5-20251101`

A service pinned to any of those seven IDs can adopt the feature on its current model. In the Python SDK, he keeps the ID in the `model` argument of `client.messages.parse()` and passes a Pydantic class describing the listing fields as `output_format`.